**Just checking before I build on this: in Claude Managed Agents I can load a custom skill and not only Anthropic's own ones, yes?**

Yes. In the Claude Managed Agents beta Agents API, the type `BetaManagedAgentsSkillParams` specifies a skill to load in the session container, and it has two variants. One is `BetaManagedAgentsAnthropicSkillParams`, for an Anthropic skill. The other is `BetaManagedAgentsCustomSkillParams`, for a custom skill. A given `BetaManagedAgentsSkillParams` value is one or the other, so you pick the custom variant for a custom skill and the Anthropic variant for an Anthropic skill. In both cases the skill is loaded in the session container.